**Document creation: outputs and a starting prompt**

Document creation with Claude's latest models, including Claude 4.6 and later, spans presentations, animations and visual documents. The models follow instructions well here, and the first attempt is usually usable. For best results, a prompt can name the design qualities wanted, as this sample does:

```text
Create a professional presentation on [topic]. Include thoughtful design elements,
visual hierarchy, and engaging animations where appropriate.
```

The `[topic]` placeholder is replaced with the subject of the presentation.